A public library's collection-analysis script resumes Claude's long jobs correctly as far as the conversation goes, but the intermediate circulation files Claude wrote minutes earlier have vanished by the second request.

The cause is a missing container ID. Agent Skills in the Claude Messages API work inside a code execution container. When a response stops with `pause_turn`, meaning the API paused a long-running Skill operation, the continuing request has to return that response's container ID in the same `container` object that lists the Skills. Without it, the request runs in a new container, and the files from earlier in the turn are lost. In the Python SDK, the continuation's parameter looks like this:

```python
container={
    "id": response.container.id,
    "skills": [{"type": "anthropic", "skill_id": "xlsx", "version": "latest"}],
}
```

The request also resends the paused response as-is in `messages` and includes the code execution tool in `tools`.